**Connectors, skills, and plugins in Claude**

MCP connectors, skills, and plugins are the three ways to customize Claude. An MCP connector gives Claude access to a tool or data source. A skill teaches Claude how to do a task the way you or your team does it. A plugin packages skills, MCP connectors, commands, and agents into one unit, which you can install once and share with other people.